The Claude Console, at https://platform.claude.com/dashboard, is a place to start building and evaluating a Claude workflow such as ticket routing. Ticket routing means using Claude to classify customer support tickets by intent, urgency and other criteria so they can be routed. The Console serves both the building stage and the evaluation stage of that work.